No network access is involved in testing the `owner-liveness-sweep` action of anthropics/claude-plugins-community. A PATH-shimmed `gh` stands in for the real command, and fixture GraphQL responses replace live ones, which makes the tests hermetic. The validate-plugins.yml workflow includes them next to the bump action's suites. The script that holds these tests is `test-sweep.sh`.